Regulatory Legal is a Claude plugin for legal professionals that watches regulatory feeds and filters them by the user's materiality threshold. It diffs, or compares, new rules against the user's policy library, then tracks gaps and comment deadlines. It also drafts proposed policy updates for review. Anthropic includes Regulatory Legal in the list of practice-area plugins in its Claude for the legal industry guide.